The "Be clear and direct" principle for current Claude models, including Claude 4.6 and later models and Claude Haiku 4.5, says to ask explicitly when you want more than a task strictly requires. Do not count on the model inferring it from a vague prompt. This prompt is less effective:

```text
Create an analytics dashboard
```

This one is more effective:

```text
Create an analytics dashboard. Include as many relevant features and interactions as possible. Go beyond the basics to create a fully-featured implementation.
```